**Reference card: finding your SDK's Files namespaces and cut-over release**

Every Anthropic SDK exposes the Claude Files API twice. Ordinary work goes through the stable namespace. A Files feature that is in beta goes through the beta namespace, with that feature's beta passed in. Each SDK also has a cut-over release in which its beta namespace changed behavior.

| Cut-over | SDK | Ordinary calls | Beta features | Pass betas with |
| --- | --- | --- | --- | --- |
| 0.1.0 (first release) | Rust | `client.files()` | `client.beta().files()` | `.add_beta()` |
| 0.45.0 | PHP | `$client->files` | `$client->beta->files` | `betas` |
| 0.122.0 | TypeScript | `client.files` | `client.beta.files` | `betas` |
| 1.2.0 | Python | `client.files` | `client.beta.files` | `betas` |
| 1.67.0 | Ruby | `client.files` | `client.beta.files` | `betas` |
| 1.68.0 | Go | `client.Files` | `client.Beta.Files` | `Betas` |
| 2.59.0 | Java | `client.files()` | `client.beta().files()` | `.addBeta()` |
| 12.44.0 | C# | `client.Files` | `client.Beta.Files` | `Betas` |

PHP keeps its beta classes in `Anthropic\Beta`.

*At the cut-over release or later,* the beta namespace no longer sends the `files-api-2025-04-14` header. It returns the shapes that the stable namespace returns, under type names that begin with `Beta`.

*Before the cut-over release,* the beta namespace's types mirror the shapes that `files-api-2025-04-14` returns. Crossing the line, for example by moving a Java project to 2.59.0, swaps those types for ones that match the stable shapes. Code that relies on the older types should remain on an earlier release until it has been migrated off them.